**My plugin is ready. Where do I submit it?**

*Validated, pushed. How do I get it into Anthropic's directory?*

Submit it from the developer portal at claude.ai/directory/manage. Two things should be true first: the plugin validates, and it has been pushed to a public GitHub repository.

In the portal, select **Submit new**, choose **Plugin bundle**, and fill in the fields. Plan and role requirements govern who can submit to the directory, so confirm that your account meets them. After you submit, a scan checks the plugin's files again and runs a security scan before the plugin is listed. If the plugin points at a remote MCP server that you run, that server needs its own submission as a connector.